"This application is not allowed by your administrator" is the message users see when they try to install Claude for Google Workspace while their organization blocks the app. A greyed-out install button on the Marketplace listing signals the same situation. Google generates the message, not Claude, and nobody but a Google Workspace admin can clear it. The admin has to allow or install the beta Docs, Sheets, and Slides extension first.